**Claude Code flag for screen reader output?**

The flag is `--ax-screen-reader`. Pass it when you run Claude Code from the command line:

```
claude --ax-screen-reader
```

That command turns on Claude Code's screen reader mode, an opt-in mode built for screen reader users. It renders the interface as plain text, letting you follow what Claude is doing without a terminal layout in the way. The flag is one of three switches for this mode. Setting the environment variable `CLAUDE_AX_SCREEN_READER=1` also enables it, and so does adding `"axScreenReader": true` to your settings.